An astronomy club's observation scheduler queries a weather tool and a star catalog, and it revises the night's plan after each answer. The volunteer who maintains it likes the results from Claude Fable 5.1 and has to pick a cloud platform for it.

The replanning comes from interleaved thinking, in which Claude reasons between tool calls. Through the Messages API, it is available for Claude Fable 5.2, 5.1 and 5 and for Claude Mythos 5.2, 5.1 and 5 on Claude Models on Google Cloud (Google managed). Microsoft Foundry (hosted on Anthropic) lists the same six models.

Microsoft Foundry (hosted on Azure) differs: its interleaved thinking list includes no Claude Fable model and no Claude Mythos model. Among these three platforms, the scheduler can stay on Claude Fable 5.1 with the Google-managed platform or the Anthropic-hosted Foundry option.